**How Claude gathers material for a standup: the tool calls in order**

The `standup` command of the partner-built Slack plugin, in the repository anthropics/knowledge-work-plugins, names three Slack tools for collecting what goes into a user's standup update. This walkthrough follows them in the order the command lists them.

1. **Find out who is asking.** Claude calls `slack_read_user_profile` and leaves out `user_id`. The result is the current user's profile, which includes both the display name and the user ID.

2. **Pull that person's recent messages.** With the ID in hand, Claude runs `slack_search_public`. The filter is `from:<@USER_ID>`, and `after:` is set to yesterday's date. The command's stated aim for this search is to capture messages from the last working day.

3. **Sort what came back.** No tool is named for this step. Claude reviews the messages and places them under three standup themes. "What I worked on" holds the topics, projects or tasks that the user discussed or contributed to. "What I'm working on next" collects any mentions of upcoming work, plans or follow-ups. "Blockers" is the third theme.

4. **Open the threads.** Where a message belongs to a thread, Claude calls `slack_read_thread` to get the full context. The command gives the reason for this call: with the full context, Claude can accurately describe what the user contributed.